`sessions.New` (`client.Beta.Sessions.New` in the Anthropic Go SDK) is meant to receive the same stored agent ID call after call. Agents in Claude Managed Agents are persistent, so the ID that `agents.New` returned once is saved and passed to every subsequent session. In production, `agents.New` runs during setup and stays out of the request path.

```go
// storedAgentID was saved when agents.New ran during setup
agentRef := anthropic.BetaSessionNewParamsAgentUnion{
    OfString: anthropic.String(storedAgentID),
}
```